The progress comment that PR Steward posts after a push says what changed and how to undo it. PR Steward is Claude Code's agent that pushes fixes to GitHub pull requests you open. To undo one of its pushes, revert the commits that this comment names. For example, a comment about commit a1b2c3d can say "To undo it, revert a1b2c3d." If you muted PR Steward's comments, find the fix in the pull request's commit list instead.